The installer finished without complaint, but when Leila, a bootcamp student, types the command in her project folder, the shell answers "claude: command not found". She is about to reinstall.

The fix is in her PATH, the list of directories the shell searches for programs. The native installer for Claude Code puts the binary at `~/.local/bin/claude`, and on Windows the directory is `%USERPROFILE%\.local\bin`. That directory has to be added to PATH.

Leila adds this line to `~/.zshrc` or `~/.bashrc`, depending on which shell she uses:

```bash
export PATH="$PATH:$HOME/.local/bin"
```

Then she restarts her terminal, which is part of the fix, and runs `claude` again from her repo. A Windows user with the same symptom adds `%USERPROFILE%\.local\bin` to PATH and restarts the terminal too.